An insurance-claims intake agent on Claude Sonnet 5.5 needs a database column that uniquely names each piece of reasoning the API discarded. Its developer is unsure what value to store.

When the Claude API's preserved-thinking check rejects a replayed block because earlier history changed, `drop_block` mode drops the block and adds an entry to `input_transformations`. The entry carries a `path` that points into the request.

The steps are:

1. Take the request body exactly as it was sent.
2. Resolve the entry's `path` against that body to get the block.
3. For a `thinking` block, store its `signature`; for a `redacted_thinking` block, store its `data`.

That value belongs to the block itself, so it stays the same across requests. The `path` is unsuitable as the key, because it shifts whenever the history is truncated or compacted.